`artifactsEnabled`, `artifactsDesignEnabled` and `artifactsSlidesEnabled` are the configuration keys that turn on Design and Slides, the design and slide deck features of Claude Desktop on third-party (3P). An administrator sets them in the MDM configuration or in the bootstrap server's response:

```json
{
  "artifactsEnabled": true,
  "artifactsDesignEnabled": true,
  "artifactsSlidesEnabled": true
}
```

Leaving out the key for Design or for Slides enables only the other feature. `artifactsDesignEnabled` and `artifactsSlidesEnabled` work only while `artifactsEnabled` is `true`.